Weekly crop reports for an agricultural cooperative come from two places: a script that calls the Messages API, and an agent in Claude Managed Agents. Both were once set up for quicker output, and the developer now wants ordinary speed on Claude Opus 5.6. He is searching for a value that means "normal".

The route to standard speed is removal of the fast mode setting. In the Messages API script, delete the `speed` parameter (`Speed` in C# and Go), and delete the `fast-mode-2026-02-01` beta header if the script sends it. What remains looks like this:

```json
{
  "model": "claude-opus-5-6",
  "max_tokens": 4096,
  "messages": [{ "role": "user", "content": "..." }]
}
```

In Claude Managed Agents the setting lives on the agent itself, so he removes `speed` from the agent's `model` object (`Speed` and `Model` in C# and Go).